**`MEMORY.md` load limit warnings**

`MEMORY.md`, the file used by Claude Code's auto memory, has a load limit of 200 lines or 25KB. Version 2.1.354, released December 21, 2026, added two signals for when the file is over that limit: a warning at start-up and a line in the output of the `/status` command.